Warehouse staff use a Ruby assistant in which Claude can call a stock-lookup function. When a reply seems to stall, the developer would like a debug view listing everything that comes down the stream, and looping over text pieces shows only the prose.

The Anthropic Ruby SDK exposes more than text. On a new stream created with `tools:` (the definitions of functions that Claude may call), `stream.each` yields the raw events plus helper events:

```ruby
stream = client.messages.stream(
  model: :"claude-opus-5-6",
  max_tokens: 64000,
  tools: tools,  # the app's tool definitions
  messages: [{ role: "user", content: "How many blue pallets are left?" }]
)

stream.each do |event|
  puts event.class
end
```

Because both kinds of event pass through the same loop, code picks out the ones it wants by class. `Anthropic::Streaming::InputJsonEvent`, for instance, carries a fragment of tool input in `partial_json`. The loop should run on a new stream.